**Import of `standardwebhooks` fails in my handler image**

*Our image lists plain `anthropic` as a dependency. The Python webhook handler for our Claude Managed Agents self-hosted worker dies on `import standardwebhooks`. What's missing?*

The `webhooks` extra. Declare the dependency as `anthropic[webhooks]` and `standardwebhooks` is installed with it. The top of Anthropic's sample handler reads:

```python
import asyncio
import os
import anthropic
import standardwebhooks  # installed by the anthropic[webhooks] extra
```

The handler needs that import for an exception class. When `client.beta.webhooks.unwrap(raw.decode(), headers=headers)` can't verify a payload's signature, it raises `standardwebhooks.WebhookVerificationError`, and the sample catches that error to reply with a 401. Rebuild the image with the extra before you start the handler. Self-hosted workers in Managed Agents are currently in beta.